`COMPACT_AT_TOKENS` is the size threshold in Anthropic's Python example of keep-tail compaction (Claude API, beta). The example sets it to 2000 so that a short conversation compacts; a real application should set it near its actual input budget.

```python
conversation_tokens = response.usage.input_tokens + response.usage.output_tokens
if conversation_tokens > COMPACT_AT_TOKENS and KEEP_TURNS < turn < len(QUESTIONS):
```

Output tokens are added because the next request resends the reply. `turn` is the current turn number in the `QUESTIONS` list, and `KEEP_TURNS < turn` requires more turns than the program keeps, so the older part is never empty.